# Design note: configuring Claude Code background sessions behind a Vertex gateway

**Context.** Our developers dispatch background sessions from agent view (`claude agents`, research preview), and each one exports these variables in their shell:

```bash
export CLAUDE_CODE_USE_VERTEX=1
export ANTHROPIC_VERTEX_BASE_URL="https://gateway.example.com"
export CLAUDE_CODE_SKIP_VERTEX_AUTH=1
```

**What travels with the shell.** A background session keeps the dispatching shell's `PATH`, so its commands find the tools the terminal finds. It also keeps the provider selection (`CLAUDE_CODE_USE_VERTEX` for us, `CLAUDE_CODE_USE_BEDROCK` for others), the `ANTHROPIC_DEFAULT_*_MODEL` aliases, and an exported `CLAUDE_CODE_EXTRA_BODY`.

**What travels only conditionally.** The endpoint and auth-bypass flag are forwarded as a pair, together with `ANTHROPIC_CUSTOM_HEADERS`, under the rules that govern a shell-exported `ANTHROPIC_BASE_URL`. The supervisor, which stops and restarts session processes, must have been started from a shell exporting the same gateway. The action must also be one of four: backgrounding your own session with `←` or `/background`, dispatching into your current directory, waking a stopped session in that directory by attaching or replying, or running `claude respawn` on a session in that directory. A forwarded gateway lives only in the running process and is never written to disk.

**What the directory provides.** Each session reads settings from the directory it runs in, as `claude` would if started there with the carried-over configuration flags. An `ANTHROPIC_MODEL` or provider variable in the project's `env` values therefore covers every background session in that directory.

**Decision.** Gateway variables move from shell exports into a settings file's `env` block. Tool lookup stays with the shell's `PATH`.